**Claude Code is telling one of our developers that the synced copy of our company plugin is not loaded. We deployed it with managed settings and also through claude.ai. Did we break something?**

Nothing is broken, and this is the expected result. When a Team or Enterprise organization rolls out a plugin through both routes, a developer can end up with two copies: one installed by Claude Code managed settings and one synced from their claude.ai account. Claude Code loads only one plugin per name. In this conflict it loads the copy that managed settings install and reports the synced copy as not loaded. Your developer still has the plugin, running from the managed settings copy. The "Name conflicts" topic describes this rule.